Arjun's nonprofit publishes its plugins in a public GitHub repository. He marked one plugin as mandatory and left the entry following the main branch, yet the plugin doesn't install by itself on Claude Desktop on 3P.

His entry uses `"installationPreference": "by_plugin"`, which in Claude Desktop 20.3155.0 or later gives each plugin in a marketplace its own level. The levels `"available"`, `"auto_install"`, and `"required"` do for one plugin what they do for a whole marketplace: users install it themselves, it installs automatically but can be uninstalled, or it installs automatically and can't be uninstalled or disabled.

The `"auto_install"` and `"required"` levels also need the same pin as a whole marketplace would. A public repository on a public host such as `github.com` must be pinned to install automatically, so Arjun sets `ref` to a full commit SHA:

```json
"ref": "a1b2c3d4e5f6a7b8c9d0e1f2a3b4c5d6e7f8a9b0",
"installationPreference": "by_plugin",
"plugins": { "deploy-guard": "required" }
```